On his laptop, a game developer has a tool server running directly in a terminal, and he wants the containers that link it to Claude to reach it there. His Docker installation is rootless, and the connection to `host.docker.internal` fails with `dial tcp ...: connect: connection refused`.

The `/create-docker-mcp-tunnel` command in the mcp-tunnels plugin, which builds an Anthropic MCP tunnel with Docker Compose, gives the cause: rootless Docker can't reach the host's network namespace. Its fix is to run the MCP server as a Compose service instead of a host process, so that it shares the network with mcp-proxy, Anthropic's proxy. The command's sample server shows the shape:

```yaml
  hello-mcp:
    image: python:3.13-slim
    working_dir: /app
    volumes:
      - ./hello_server.py:/app/hello_server.py:ro
    command: sh -c "pip install --quiet mcp && python hello_server.py"
    restart: unless-stopped
```

The proxy's route for it is `echo: http://hello-mcp:9000`.